**Newbie question: can I run everything at `low` effort on Claude Opus 4.8 to keep things cheap and snappy?**

Only some of it. The effort parameter trades capability for faster speed and lower cost, and `low` sits at the bottom of that scale. Reserve it for short, scoped tasks and for latency-sensitive workloads that are not intelligence-sensitive. Claude Opus 4.8 respects effort levels strictly, especially at the low end, so at `low` it keeps its work to what was asked. On moderately complex tasks, that brings some risk of under-thinking, meaning less reasoning than the problem needs. Harder requests belong higher up: most intelligence-sensitive use cases need at least `high`, and most coding and agentic ones do best at `xhigh`.